The Branch C pass criteria in the `smb-onboard` example of Anthropic's Small Business plugin govern the case where an owner's tool connects through Zapier because it has no native connector. They require Claude to check the native connector directory before offering Zapier, in line with Step 2 of the `build-connector` skill. They also require that `build-connector` run only after the owner has chosen it, never by default.